On Claude Enterprise, a third-party skill you have just uploaded or edited may be unable to run right away, with most waits lasting about one to two minutes. During that time it is being checked for malicious content. A skill that ends up blocked stays unusable until the flagged problem is fixed and the skill is uploaded once more. This happens only in organizations that have turned on skill scanning.